**Pull request comments: a Python reorder tool for a warehouse assistant**

The change below registers a tool with the tool runner, the beta helper in Anthropic's Python SDK that executes tools when Claude calls them.

```python
from anthropic import Anthropic, beta_tool

client = Anthropic()


@beta_tool
def place_reorder(sku, quantity):
    return {"sku": sku, "ordered": quantity}


runner = client.beta.messages.tool_runner(
    model="claude-opus-5-6",
    max_tokens=1024,
    tools=[place_reorder],
    messages=[{"role": "user", "content": "Reorder 40 units of SKU A12."}],
)
for message in runner:
    print(message)
```

**Comment 1, on the signature.** `@beta_tool` derives the JSON schema from the function's arguments and docstring, and tools are meant to carry type hints and a docstring. This function has neither. Please add both.

**Comment 2, on the return value.** A dictionary is structured data and has to be encoded as a string first. The string then becomes one text content block. A version that addresses both comments, with `import json` added at the top:

```python
@beta_tool
def place_reorder(sku: str, quantity: int) -> str:
    """Place a reorder for a product.

    Args:
        sku: The product code
        quantity: Number of units to order
    """
    return json.dumps({"sku": sku, "ordered": quantity})
```

**Comment 3, on the runner.** No change needed here. Listing the decorated function directly in `tools` is correct, and so is iterating with `for message in runner:` to see each message.

**Comment 4, blocking.** The ticket says a manager must approve every reorder before it is placed. That is human-in-the-loop approval, one of three cases that call for the manual loop, where our own code handles tool calls and results. Custom logging and conditional execution are the other two. This feature should move to the manual loop.